Roughly 1 hour after issue, a Google identity token expires, so a single fetch at startup cannot carry a Google Cloud workload's Claude API access indefinitely. Who handles renewal under Workload Identity Federation depends on how the workload is written. An Anthropic SDK client that was given a token provider (in Python, `identity_token_provider`) automatically asks it for another identity token and repeats the exchange ahead of expiry. Shell scripts get no such help: any that outlive the access token need a timer that refreshes and exchanges again, and the access token's lifetime is given by `expires_in`.